**One turn, in order: a walkthrough of the assistant-ui × Claude Managed Agents quickstart**

The quickstart in `managed-agents/assistant-ui` of anthropics/claude-quickstarts lets a user drop in a CSV and ask questions about it. This timeline follows a turn in which an approval is left waiting.

**Attach.** The browser first opens `/api/sessions/[id]/stream`. A Managed Agents stream delivers only events emitted after it attaches, so `session-controller.ts` makes the stream open before the message is posted. That one tail stays open across turns and through approval pauses.

**Check.** Like every session-touching route, this one goes through `ownedSession()` in `lib/owned-session.ts`. The ID has to look like an ID, resolve, belong to the quickstart's agent, carry the metadata tag and not be archived.

**Pause.** The agent asks to run `bash`, and the user leaves the Allow/Deny gate open for several minutes.

**Approve.** Clicking Allow sends `user.tool_confirmation`. Its `tool_use_id` is the `sevt_...` id of the `agent.tool_use` event, found in `stop_reason.event_ids`.

**Retry.** Although the gate waits indefinitely, the sandbox does not stay hot, so the first execution can return `Tool execution was interrupted by a crash. Please retry.` The setup guide describes this as expected: the agent re-issues the command, a second gate appears, and the warm sandbox runs it. The failed attempt stays visible in red above the retry.

**Chart.** `show_chart` is a custom tool, so it needs `user.custom_tool_result` keyed by `custom_tool_use_id`; a `user.tool_confirmation` for that id would return a 400. The controller replies automatically once it renders, or at the next opening of the session if the tab closed mid-turn.

**Download.** The file route also verifies that the file belongs to that session. The guide says forks should keep this check and `ownedSession()` wherever a client supplies an ID.